`Role` cases should be replaced by strings in code for the Claude API PHP SDK at API version `2026-10-21`. Handing a case to `withRole()` triggers a `TypeError`, since the method accepts only the string. An array message with a case as its `'role'` keeps running, but PHPStan reports it, so write:

```php
['role' => 'user', 'content' => 'Hello, Claude']
```

Giving a message a different role is done by building the class of that role.